`CLAUDE-SECURITY-PRECONDITIONS.md` is an optional file that Claude can write during `/claude-security:threat-model`, a Claude Security plugin command in Claude Code. The choice is offered when there's a scan report, and the file goes in that report's folder. For each finding, it says whether the preconditions are `met`, `not met`, or `not shown` in the material that Claude read.